**I administer our CARTO account. My understanding is that Claude acts with the permissions of whoever is using it and that its actions can be traced back to that person. Have I got that right?**

That matches what CARTO states in its Claude marketplace listing. The listing says: "Claude operates with your existing permissions, and actions are logged and attributable to the user." When someone works through the CARTO MCP Server, the server that lets Claude run spatial analyses and edit maps, Claude uses the permissions that person already has, and the logged actions are attributed to that person. CARTO makes a third governance claim in the same place: maps and workflows remain governed CARTO assets when Claude works with them.